**We run our infrastructure through Terraform, and we already created some Claude Platform resources by other means. Can Terraform manage them, or would we have to start over?**

Claude Platform resources can be managed under Terraform, and importing existing resources is part of that, so import is the route to look at for what you already built. Plan your authentication with care, because the credentials needed are specified per kind of resource. Look up the requirement for each kind you intend to manage. The Terraform page on platform.claude.com is the starting point for installation, authentication, per-kind credentials, how each resource behaves under Terraform, and importing; it covers these topics or links to the pages that do.